**Q: Our collector doesn't take traces on `/v1/traces`. Can an Anthropic telemetry destination post to a different path?**

A: Yes. On `anthropic_beta_telemetry_destination` in the Anthropic Terraform provider, set `traces.endpoint_url` to the full URL of your collector's traces endpoint. The API posts traces to that URL exactly as given and appends nothing.

The URL must have the same scheme, host and port as the destination's top-level `endpoint_url`, and it can be at most 2,048 characters. It follows the same rules as that top-level URL, except that any path is allowed: it must use `https` and a hostname, not an IP address, the port must be 443 if given, and it must not contain a query string, a fragment, or a username and password.